The object-arrival check in Enterprise Frontier Safeguards (EFS, beta) confirms that new objects reach your bucket after you send test requests to a new workspace on Claude Models on Google Cloud (Anthropic managed). It has one stated exception. When the bucket already receives data from another workspace, new objects don't demonstrate that the new workspace's change has taken effect. The check can't settle the question in that setup, so ask your Anthropic account team, and hold real traffic until you have.